**`anthropic_beta_organization_webhook` after a replacement**

`anthropic_beta_organization_webhook` in the public beta Anthropic Terraform provider represents an organization-owned webhook endpoint whose deliveries are signed. When Terraform replaces the endpoint, it creates a new endpoint with a new signing secret. The secret therefore has to be regenerated again after each replacement, using the resource's `id` in the same API call that follows first creation:

```
POST /v1/organizations/webhooks/{webhook_endpoint_id}/regenerate_signing_secret
```